Retention settings deserve a check before any code changes in a move from Claude Opus 5 to Claude Fable 5.2. The newer model needs 30-day data retention, and without it Claude API requests from the workspace or organization come back as a 400 `invalid_request_error`. Organizations that ran Claude Opus 5 under a legacy zero data retention arrangement (Legacy ZDR) are the ones affected. They should enable 30-day retention for the workspace or confirm eligibility with their Anthropic account team, since use under Legacy ZDR needs Anthropic's express authorization.